**Q: Surely validation only matters for the final report? I just want to paste an early score from my Claude app eval into chat.**

A number in chat needs the same check as a number in `metrics.md` or `report.html`. The sanity check comes before you present a figure anywhere. It asks two things of every metric on every row: is the value present, and is it plausible? An overall score can look reasonable while individual rows hold missing or impossible values, so inspect the rows themselves. A `cost_usd` of `$0.00` or an empty `usage`, for example, is almost never a real measurement. If you spot something like that in output you're about to show, stop and don't present it until the runner is fixed.